The `agent` object in the example response of the beta Get Session (Amazon Bedrock) endpoint holds the agent configuration of a Managed Agents session, embedded inside the session itself. Its fields are `id`, `description`, `mcp_servers`, `model`, `multiagent`, `name`, `skills`, `system`, `tools`, `type` and `version`. The example's `id` starts with `agent_`, and `type` is `agent`. A partial excerpt from this Claude API response:

```json
"agent": {
  "id": "agent_011CZkYpogX7uDKUyvBTophP",
  "name": "My First Agent",
  "type": "agent",
  "version": 1
}
```